**We run two workspaces in one organization and send Claude identical prompts from both. Will one warm the prompt cache for the other?**

Don't count on it. On some platforms, Claude's prompt caches are isolated between workspaces within an organization, so there an entry written in one workspace isn't available to the other.

Two rules hold regardless of platform. First, the cache key is a cryptographic hash of the prompt up to the cache control point (the place marked by `cache_control`), which means only requests with identical prompts can access a given cache. Second, caches are never shared across organizations. A different organization that sends exactly the same prompt cannot read your entry, and you cannot read theirs.